When the Anthropic API stops accepting a beta value that a workspace resource sends, the fix in the public beta Anthropic Terraform provider is to correct the list of values and then run:

```
terraform apply -refresh=false
```

That list goes out in the `anthropic-beta` header, on top of whatever the provider's own `betas` setting sends. Editing nothing but the list results in an in-place update. On `anthropic_beta_workspace`, the list is the argument named `betas`.